The Listen Labs listing in the Claude marketplace presents the plugin as a way to make Listen Labs "a native part of your research workflow." It goes on to call this "an AI-powered research assistant." According to the listing, that assistant helps the user synthesize qualitative findings faster and with deeper insight. These benefits are the listing's own description of the plugin.